**Q: We're about to write the docs for our first MCP server. A teammate says we need several working examples for each big feature, not just one. Is she right, and what else belongs in there?**

She is right. The best practices reference in the mcp-builder skill of the anthropics/skills repository calls for working examples, at least 3 per major feature. It lists four other documentation requirements. The docs should clearly cover all of the server's tools and capabilities. They should document security considerations. Required permissions and access levels should be specified. Rate limits and performance characteristics need to be documented as well.